**Adding `offline_access` later replaces the customer's connection**

Plan to overwrite two stored values if you ask an already linked customer for more access: the connection ID and the OAuth tokens. The old connection between their Claude organization and your user profile doesn't survive the code exchange, and neither do its tokens. A new connection takes its place under a different ID. Linked billing on Claude Platform (beta) handles every change of scopes this way, including the move from `billing:attribution` to `billing:attribution offline_access`.